**Finding a project's folder on disk**

To locate the folder that holds a project in Claude Desktop on third-party (3P), for example to copy it from an old device, look inside a folder named **Projects**, which is the default location. The path that contains **Projects** appears in the app's settings, and its label depends on the version. Before 19.9903.0, open **Settings > Cowork** and read **Cowork files**. From 19.9903.0 on, open **Settings > Desktop app** and read **Storage folder**.